A user's Claude Desktop on third-party (3P) data can end up inside the app package, under `%LOCALAPPDATA%\Packages\Claude_pzs8sxrjxfjjc\`, although the app opened successfully. One cause is endpoint security software blocking the program that builds the application-data directory for someone who had no data yet, and the data stays there even after the program is allowed. Version 7.37095.0 and later run this program on Windows Server 2022 and Windows 10 version 21H2 or later, with the Microsoft Store package excluded. Its name is `claude-make-data-folder.exe`.